**Q: The PR under mine merged and mine now points at the default branch. I assume the review crew's earlier result just carries over?**

It doesn't. After a retarget, the check from the pull request review crew (`pr-review-crew` in anthropics/claude-quickstarts) waits until the crew has reviewed the whole pull request and counted how many people must approve for the new base. That new count never drops below an earlier one, so changing the base cannot reduce the approvals you owe.

This applies to pull requests that people open. The crew's own stacked pull requests, the ones it uses to offer fixes from branches named `review-crew/pr-N`, are skipped by the crew unless they go into the default branch.